Two columns, "manual" and "automatic", organize the Claude activity report at a botanical garden. The developer files every event tied to a staff member's account under "manual".

In the Compliance API Activity Feed, `actor.type` does not split so cleanly. `system_actor` marks automated background processing by Anthropic systems that runs with no user or customer credential; its `service` field names the process when that is known and can be `null`. Those events belong safely under "automatic". The other side is mixed. A process that Anthropic runs on a user's behalf can be attributed to that user as `user_actor` rather than `system_actor`, so a `user_actor` record does not guarantee that the person performed the action.

Renaming the first column "attributed to a user" keeps the report accurate.